**I want my own wording on commits that Claude Code makes, nothing added to pull requests, and no session link. What would that config look like?**

All three fit in one `attribution` object in a Claude Code settings file:

```json
{
  "attribution": {
    "commit": "Generated with AI\n\nCo-Authored-By: AI <ai@example.com>",
    "pr": "",
    "sessionUrl": false
  }
}
```

The `commit` string replaces the commit attribution that Claude Code would otherwise add, so swap in the text you prefer. An empty `pr` string removes the attribution from pull request descriptions, and setting `sessionUrl` to `false` drops the session link. Keep the empty `pr` entry in place: if you set `commit` and leave `pr` out, Claude Code uses its default pull request text.